# Decision guide: what to do with an MCP server that already works

You have an MCP server, a program whose tools Claude can call and which Claude users see as a connector. It answers requests on your machine. The next step depends on what you want from it.

**"I want to try it in a Claude chat, but it only runs on my laptop."**
Expose it through a tunnel. A server that has not left your machine can be tested in Claude as a custom connector that way.

**"It has a public URL, and I want it in my own account."**
Add it by URL as a custom connector on your Claude account.

**"I want people to find it in Claude."**
Submit the server for review for publication in the directory. Adding a custom connector puts the server in one account, while publishing to the directory is what lets people find it.

**"I want Claude to know when the connector is the right tool."**
Build a plugin. A plugin can bundle the connector with a skill that teaches Claude when to use it, and you can submit the two to the directory.

**"I want people to see the result in the chat as more than text."**
Add an interactive UI to the server. For a dice-rolling tool named `roll_dice`, this could be a small interface that shows the dice within the conversation.

| Need | Choice |
|---|---|
| Chat test of a server on your machine | Tunnel plus custom connector |
| Personal use of a hosted server | Custom connector added by URL |
| Discovery in Claude | Directory submission and review |
| Teaching Claude when to use the connector | Plugin with a skill |
| Visual result in the conversation | Interactive UI |